# A conversation during cloud cleanup week

Two engineers are going through buckets that look unused. One of them is registered as customer-owned storage for Enterprise Frontier Safeguards (EFS), a Claude Platform feature in beta.

**Priya:** This one was **Active** in the Claude Console last month. We moved the last workspace off it, so I expected it to go back to **Ready**.

**Tomas:** **Active** means that at least one workspace is set to use it, and **Ready** means that it's activated and no workspace uses it. A bucket that a workspace once used and none uses now shows **Draining** instead. For Amazon S3, the Admin API's `status.type` values for those three are `active`, `available`, and `draining`.

**Priya:** No workspace points at it. Can I remove the bucket, or at least revoke Anthropic's access?

**Tomas:** Neither. While it's **Draining**, we have to keep the bucket and Anthropic's access to it.

**Priya:** Would we find out if somebody broke it by accident?

**Tomas:** Not from the label. Anthropic checks a bucket before a workspace first uses it, and then daily if it's in use or **Draining**. But a **Draining** bucket that fails the check still shows **Draining**. And if the daily check is inconclusive, neither the status nor the last-checked time moves, even when the bucket has stopped working.

**Priya:** So a failure is silent?

**Tomas:** A failed check usually produces an email, **Draining** buckets included. It normally goes to the members of the organization who can manage encryption keys.

**Priya:** Our subsidiary is on Claude Platform on AWS.

**Tomas:** There, and on Claude Models on Google Cloud (Anthropic managed), Anthropic usually emails the person who completed the organization's setup instead.